**Old wording that is harmless in one block and misleading in another**

Leftover text about unfinished work is safe in some merged async results on the Claude API and risky in others. After a response was left out of `messages`, "so far" may stay in a block that joins earlier output with new output under the new `status`, because the API tells Claude the `status` of a late result. That block began as a progress update. In a block that began as the call's first running result, similar text beside a final outcome is accepted by the API, yet it can make Claude call `wait` instead of reporting.